**Writing the IAM role for people who need the Claude Console on Claude Platform on AWS. Which permission, and what do they do with it?**

Give the role this permission:

```text
aws-external-anthropic:AssumeConsole
```

Claude Console access for Claude Platform on AWS is federated through AWS IAM, so the route begins in AWS. A user assumes the role, opens the Claude Platform on AWS service page in the AWS Console, selects **Admin** or **Developer**, and clicks **Sign in**. The AWS Console then issues a JWT (a JSON Web Token) and redirects the browser to `platform.claude.com`. This permission covers opening the console; calling the API takes other IAM actions, such as `aws-external-anthropic:CreateInference`.